Every conforming host being able to read every conforming Agent Skill depends on there being just one way to retrieve a skill over the Model Context Protocol (MCP). Add a packed archive as a second way, and a host that only reads files individually would fail on an archive-only skill, which forces hosts to build both paths. The Core Maintainers treated this as a compatibility hazard. Together with unpacking risk, it is why archive distribution was taken out of SEP-2640, the Skills Extension created 2026-04-23.